**Shift handoff: Claude Enterprise MCP tunnel on Docker Compose, CA switch in progress**

*Background.* Our MCP tunnel (Claude Enterprise, Docker Compose, a first host and one added host) lost its stored certificate authority (CA), and setup added a replacement. The switch runs in three steps: serve the new certificate, check the new CA by fingerprint and tool call, then revoke the old CA and the setup token. We are partway through step one.

*Done.* On the first host, `openssl verify` printed `OK` for the stored CA and server certificate. I then reran this from the deployment directory:

```bash
docker compose logs --since 1h mcp-proxy
```

The one `TLS certificate reloaded` line was older than the setup run, so it didn't count. No newer line arrived within 2 minutes, which is the limit, so I created the proxy and tunnel client containers again.

*Still to do.*

1. Copy the new server certificate from the first host to the added host. Every added host needs its copy, and that finishes step one.
2. Print the install's CA fingerprint and send it to an Owner (Owner or Primary Owner), who compares it with the CA that setup added under **Certificates** on the tunnel's page. If they don't match, leave everything unrevoked and replace the CA that setup created.
3. If they match, confirm that the added host has the new certificate, then run a tool call through the tunnel.
4. Start step three only after that test passes.

*Caution.* Both CAs are still listed and unrevoked. Leave the old one alone for now, because the added host may still be serving the old certificate, and requests fail immediately on an install whose CA is revoked.